One model appears in the Claude API's list for task budgets and in no other platform's list. Task budgets, in beta through the Messages API, set an advisory token target for an agentic loop, and they are also offered on Microsoft Foundry, Claude Models on Google Cloud and Claude Platform on AWS. The model missing from all of those other lists is Claude Mythos Preview, so pairing it with a task budget means using the Claude API.